**Q: Besides collecting the issuer URL, what do I need to hand a customer when onboarding them for Claude Managed Agents grants? Some of ours have both staging and production accounts.**

Three things, done once per customer. They apply to workload authorization grants, the beta JWTs that let agents in Claude Managed Agents obtain tokens for your MCP server.

First, tell the customer which scopes to request. Second, since your customers can hold several accounts, assign each account an identifier, for example `acme-prod`, for the customer to set as `aud_tenant`. Third, provide a way for them to decide what their agents may do. They should be able to apply a single policy across all of their agents, or to narrow access by workspace or by agent ID.